**`.claude.json` options removed in Claude Code 2.0.8**

Four deprecated `.claude.json` config options were removed in Claude Code 2.0.8 on October 4, 2025: `allowedTools`, `ignorePatterns`, `env` and `todoFeatureEnabled`. Users were told to configure these in `settings.json` instead. Version 2.0.8 also changed the default Sonnet model on Bedrock to `global.anthropic.claude-sonnet-4-5-20250929-v1:0`, and it added drag-and-drop support for files and folders in the IDE chat.